**An advisor that knows how much room it has left**

When advisor output is capped, the server tells the advisor model how many tokens remain, so the advisor can shape its response to fit the limit. Anthropic's test on a hard reasoning benchmark saw mean output fall about sevenfold relative to no cap, while almost no calls were truncated and quality showed no detectable degradation. The configuration behind that result, and the one Anthropic suggests starting from, is `max_tokens: 2048` on the definition of the beta advisor tool (`advisor_20260301`) in the Claude Messages API. Results on other workloads need their own check.